An inventory analyst has a script that loads rows into Snowflake through its HTTP interface. Some columns hold whole numbers, some hold decimals, some are yes-or-no flags, and he also wants to insert many rows in one call.

In the Snowflake SQL API v2, each bound value carries a `type` that says how to coerce its string. The reference in the snowflake-api skill of Anthropic's claude-tag-plugins repository lists the non-temporal types:

- `FIXED` for INTEGER/NUMBER, as a decimal string
- `REAL` for FLOAT, as a decimal string
- `TEXT` for VARCHAR, as a raw string
- `BINARY` for BINARY, as a hex-encoded string
- `BOOLEAN`, as `"true"` or `"false"`

For a batched insert, an array binding sets `"value"` to a JSON array of strings:

```json
{
  "statement": "INSERT INTO my_table VALUES (?)",
  "bindings": { "1": {"type": "TEXT", "value": ["foo", "bar"]} }
}
```